**Q: I've used Claude for a while, and I always went through Customize in the sidebar. A colleague says it's simply been renamed Plugins. Is that right?**

Your colleague has it right. When Anthropic introduced the single Plugins page in Claude, the sidebar item called Customize became Plugins. In the words of the Claude changelog, "Customize in the sidebar becomes Plugins." The new name matches the Plugins page, which replaced the separate Skills, Connectors, and Plugins tabs. So where you once looked for Customize in Claude's sidebar, look for Plugins instead. The page is available on the Free, Pro, Max, and Ultra plans.